**`DISABLE_AUTOUPDATER` for the self-hosted Agent Proxy account**

`DISABLE_AUTOUPDATER`, set to `"1"`, turns off Claude Code's automatic updates for the `agent-proxy` account that runs the self-hosted Agent Proxy (public beta). It goes in that account's `~/.claude/settings.json`:

```json
{
  "env": {
    "DISABLE_AUTOUPDATER": "1"
  }
}
```

A different variable, `CLAUDE_CODE_DISABLE_NONESSENTIAL_TRAFFIC`, must stay unset for the same account.